**Can advisor and async-tool cleanup wait until the old release is up?**

*I figured we'd redeploy our earlier self-hosted Claude Managed Agents release, see what breaks, and fix those agents afterward. We're on 0.20.0 today.*

Do both fixes first, while 0.20.0 is still running.

For advisors, a release older than 0.20.0 can't start sessions for any agent that has a session advisor. Go through your agents and remove the advisor from each one that has it.

For async tools, the risk is to sessions that use them, because their turns can fail on the old release. Let each such session finish on 0.20.0, and archive it once it's done.

With those changes made, along with any for other 0.20.0 features you've used, proceed to the redeploy.